**1-hour TTL or keep-alive: reach and limits**

The 1-hour cache TTL (time to live) and the keep-alive are the two Claude prompt caching options for calls that share a cached prefix but arrive more than five minutes apart. The 1-hour TTL has a ceiling: it doesn't reach calls spaced hours apart. Neither option is needed when the cache already reads well, since such a cache requires no change. Misses that come from concurrent batch requests are not cache breakers, the term for things that prevent a prefix from matching.